**PowerShell tool timeouts in Claude Code**

The PowerShell tool in Claude Code follows the same foreground timeout rules as the Bash tool. It reads the same two environment variables, both in milliseconds: `BASH_DEFAULT_TIMEOUT_MS`, the timeout when Claude passes none (two minutes by default), and `BASH_MAX_TIMEOUT_MS`, the ceiling on what Claude requests (ten minutes by default). Background commands in unattended sessions, such as a `-p` run or a CI job, are governed by a separate time limit.